**`TelemetryDestinations.Workspaces.Add` and `.Remove` (Anthropic Go SDK, beta)**

`Add` and `Remove` on `client.Beta.Organization.TelemetryDestinations.Workspaces` are beta methods of the Anthropic Go SDK. Both call /v1/organizations/telemetry_destinations/{destination_id}/workspaces/{workspace_id}: `Add` with POST, `Remove` with DELETE. Their positional string argument is `workspaceID`, whereas `List` on the same service takes `destinationID` in that position. `Add` returns `*anthropic.BetaTelemetryDestinationWorkspace`, and `Remove` returns `*anthropic.BetaDeletedTelemetryDestinationWorkspace`.

```go
client.Beta.Organization.TelemetryDestinations.Workspaces.Add(
	ctx context.Context,
	workspaceID string,
	params anthropic.BetaOrganizationTelemetryDestinationWorkspaceAddParams,
) (*anthropic.BetaTelemetryDestinationWorkspace, error)

client.Beta.Organization.TelemetryDestinations.Workspaces.Remove(
	ctx context.Context,
	workspaceID string,
	params anthropic.BetaOrganizationTelemetryDestinationWorkspaceRemoveParams,
) (*anthropic.BetaDeletedTelemetryDestinationWorkspace, error)
```